1Password for Claude reveals one thing to Claude: which login was used to complete a task. It does not expose the user's passwords, one-time codes, or the contents of the 1Password vault. Neither the password nor any one-time code enters Claude's context, Claude's memory, or Anthropic's systems. The integration is in beta for paid plans using Claude Desktop on macOS with Claude in Chrome.